**Connection reset to Claude for Government in both browsers: next step?**

*Q: I've tried a second browser on the same computer and Claude for Government still fails with a connection-reset error. How do I tell whose side the block is on, and what should I send if I escalate?*

A: Open the address from outside your agency's network, for example on a phone using cellular data. If the phone shows a web page rather than a connection error, ask your network team to allow the host in that address along with the hosts required for Claude for Government network access.

When the phone fails too, or the network team finds no block, contact your Anthropic representative. Include the address, the time and time zone of the error, and your network's public IP addresses.